A product manager is sketching a shopping helper that would browse stores for customers, and she has to decide which steps it may take alone. The safety notes in the README of Anthropic's browser-use-demo quickstart give guidance. Among the precautions suggested for minimizing the risks of browser automation is asking a human to confirm decisions that may result in meaningful real-world consequences. The same applies to any task that requires affirmative consent, and the README's examples are accepting cookies, executing financial transactions and agreeing to terms of service. In her design, a cookie banner, a payment and a terms checkbox would each wait for a person's confirmation. The README also asks developers to inform end users of relevant risks and to obtain their consent before enabling browser automation in their own products.